Rashid operates a study-help platform and has just frozen a customer's account for an unpaid invoice. His own database reflects the freeze, but the customer's record in the Claude API still says the account is active.

He can state the change with the Claude API's Update User Profile endpoint, `POST /v1/user_profiles/{user_profile_id}`. The `external_user_details` parameter holds details about the entity as the platform states them, and `account_status` is one of its fields. With `$USER_PROFILE_ID` set to the profile's `uprof_...` ID, he runs:

```bash
curl https://api.anthropic.com/v1/user_profiles/$USER_PROFILE_ID \
    -H 'Content-Type: application/json' \
    -H 'anthropic-version: 2026-10-21' \
    -H "Authorization: Bearer $ANTHROPIC_API_KEY" \
    -d '{"external_user_details": {"account_status": "suspended"}}'
```

Other fields stay as they are. The status can be replaced later but not cleared, and `null` is rejected. The legacy `user-profiles-2026-03-24` and `user-profiles-2026-08-18` beta headers do not accept `external_user_details`.